"How does this look? Anything you'd change?" is the kind of inline question Claude asks when a skill's test results can't be shown in a browser. A VM with no display, as on Claude.ai, or a remote server can cause this. The conversation then replaces the browser-based reviewer: every test prompt appears with its output, and file outputs like .xlsx or .docx are written to the filesystem with their location given for download. This fallback is set out in the Claude.ai guidance of skill-creator, found in the anthropics/claude-plugins-official repository.